To point Terraform at a Claude Managed Agents deployment, a configuration can give the deployment's unique identifier as a String or describe it with nested filters; it can also pass a list of strings for the beta header. These three inputs are `deployment_id`, `find_one_by` and `betas`, the optional arguments of `anthropic_beta_deployment`, a data source in the public beta Anthropic Terraform provider.

```hcl
data "anthropic_beta_deployment" "by_filter" {
  find_one_by = {
    agent_id = var.agent_id
  }
}
```